**Collecting transactions and balances for every wallet in a TRES Finance org**

To pull full data for all of an organization's newly uploaded wallets, the call to the TRES Finance mutation needs only the mode flag, and the wallet ID list is left out:

```
triggerCommit(balancesOnly: false)
```

Here `false` means full collection, covering transactions as well as balances. Once the job is triggered, the recommended follow-up is balance validation, to be run after collection has finished. This scenario is the first illustrative dialogue in the TRES Finance plugin's tres-data-collection-commit skill, where Claude handles a first-time onboarding for the example org "Acme Labs."